**A backup script that doesn't carry over to Microsoft Foundry**

A translation agency's developer has a nightly job that downloads each uploaded version of the agency's style-guide package for archiving. The agency is moving its Claude workload to Microsoft Foundry, and he is checking which parts of the setup will carry over.

The style-guide package is an Agent Skill, a bundle of instructions and resources that Claude uses automatically when relevant. Agent Skills are stable on Microsoft Foundry, with two limits:

- They work with Hosted on Anthropic deployments only.
- The skill version download endpoint is not supported on Foundry:

```
GET /v1/skills/{skill_id}/versions/{version}/content
```

He first confirms that the new deployment is Hosted on Anthropic. Because his nightly job depends on the download endpoint, he drops that call for Foundry and archives the Skill's files from the agency's own working copy instead.